A company that restructures every year does not get its restructuring charges added back to EBITDA. The add-back is reserved for items that are truly non-recurring, such as closing a facility or paying one-time severance, and it comes with a written record of what the charge was and why it will not recur. That rule is the first of the EBITDA adjustments in datapack-builder, the data pack skill in Anthropic's investment-banking plugin on GitHub (financial-services repository).